**Member data export and the import wizard**

Member data export and the import wizard are what admins turn on to prepare Claude Enterprise users for a move to Claude Desktop on 3P, the desktop app on a third-party cloud provider. Admins can then choose optional import settings, such as the import prompt, the organization allowlist, and rollout by group. They also confirm that devices can reach the hosts sign-in import needs. Any change to the claude.ai SSO connection or SCIM directory should wait until the last import, or be scheduled between waves.